**Containing a leaked key or runaway script on custom rate limits**

A script that misbehaves, or a Claude API key that has leaked, can produce usage that nobody planned for. Claude API organizations that have custom rate limits can guard against this by putting two kinds of limits in place through the Claude Console. Workspace rate limits are set at platform.claude.com/spending/rate-limits, the Rate limits page. Spend limits are set at platform.claude.com/spending/spend-limits, the Spend limits page. Anthropic advises such organizations to configure both.